**A teammate says files on Microsoft Foundry behave just like on the Claude API, agent sandboxes included. Is that right?**

Only partly. On Microsoft Foundry (hosted on Anthropic), the Files API is available with the Messages API on all models. You upload a file, receive a `file_id`, and refer to it in a `document`, `image` or `container_upload` block instead of resending the content, provided the model supports that file type.

Your teammate goes too far on agents. The Messages API is the only API listed for the Files API on Foundry, and Managed Agents does not appear there. If your design depends on mounting uploaded files in a Managed Agents sandbox, the listed platforms are the Claude API, Claude Platform on AWS, and Claude Models on Google Cloud (Anthropic managed).